**A software question that retrieves medical text**

Suppose someone asks a Retrieval Augmented Generation (RAG) system "How many bugs did engineers fix this year?" and the prompt gets filled with medical research instead of software engineering material. This can happen when the document covers both topics and its medical portion happens to contain "bug" with another meaning. Claude Academy's "Claude with Amazon Bedrock" course uses this case to illustrate poor chunking, that is, splitting a document into pieces in a way that lets irrelevant context reach the prompt.